**Sending Claude Code metrics to two exporters at once**

Watching Claude Code metrics on the console doesn't require switching off the export to an OpenTelemetry (OTLP) backend, because one session can feed several exporters. With `CLAUDE_CODE_ENABLE_TELEMETRY=1` set and a protocol chosen, for example `OTEL_EXPORTER_OTLP_PROTOCOL=http/json`, join the exporter names with a comma and assign the result to `OTEL_METRICS_EXPORTER`:

```bash
export CLAUDE_CODE_ENABLE_TELEMETRY=1
export OTEL_EXPORTER_OTLP_PROTOCOL=http/json
export OTEL_METRICS_EXPORTER=console,otlp
```